# Decision guide: which Claude Agent SDK option extends my agent?

The Claude Agent SDK adds capabilities through fields of the options object given to `query()`: `Options` in TypeScript, `ClaudeAgentOptions` in Python. Start from the need and pick the field that serves it.

**The agent has to use tools that live on an external server.** Configure `mcpServers` in TypeScript or `mcp_servers` in Python. This option holds external tool servers and connects the agent to external tools with MCP.

**The agent needs subagents.** Put their definitions in `agents`.

**Your code should run at certain moments in the agent's lifecycle.** Register callbacks in `hooks`. Settings files such as `.claude/settings.json` can hold hooks too, and the working directory set by `cwd` determines which project's settings and hooks load.

**The session should load particular skills.** The `skills` option controls which skills load. Where session skills are discovered depends on the working directory.

**The session should load particular plugins.** The `plugins` option makes that choice.

**Another program will consume the agent's answer in a fixed shape.** Supply a structured output schema with `outputFormat` in TypeScript or `output_format` in Python.

Four of these six options, `agents`, `hooks`, `skills` and `plugins`, are written the same way in TypeScript and Python. Only the MCP option and the structured output option have a separate spelling for each language. All the fields are optional, and their types and defaults are listed in the `Options` and `ClaudeAgentOptions` references.